A developer may want Claude to call tools on an MCP server that stays private, with no publicly listening port. The Claude Platform feature built for this is MCP tunnels. Because it is currently a research preview, using it begins with an access request, which is submitted through the form at https://claude.com/form/mcp-tunnels. Claude Enterprise has its own separate guide for MCP tunnels.